A support team lead wants Jira to notify an internal tool whenever something happens, so that nobody has to check by hand. Her scripts reach Jira Cloud with Basic auth, meaning an email address and an API token, and she assumes the same credentials can register the notification.

They cannot. The Jira Cloud endpoint reference in the jira-api skill, part of the jira plugin in the anthropics/claude-tag-plugins repository, describes this endpoint as managing dynamic webhooks:

```
GET/POST/DELETE /rest/api/3/webhook
```

Dynamic webhooks are the ones registered by OAuth2 or Connect apps, and the endpoint is not available to Basic-auth API tokens. With token credentials, the route is the Jira site admin UI, where the webhook is set up instead. The REST endpoint becomes an option only when the integration is an OAuth2 or Connect app.